**Is there a deployment-wide way to stop Claude Desktop SSH sessions on Amazon Bedrock from picking up AWS profiles that live on the remote hosts? Going host by host isn't practical for us.**

Set `inferenceBedrockAwsDir`, the key that names the folder for the AWS files, to a folder outside the user's home directory, and move the device's AWS files there. SSH sessions are then refused unless a launcher on the host starts Claude Code.

This option doesn't suit a single sign-on profile, which must stay in `~/.aws`, where `aws sso login` saves its token. Deliver the key where users can't change it. For a Claude Code engine that is already running, stop its processes on the host and revoke its credentials in AWS.